One morning Liam's change monitor raised alerts for a dozen teams at once, although an administrator had only added configuration for a single new team at the top of the ranking. Nobody had edited the other twelve.

Liam's monitor watches `updated_at` in the entries from `GET /v1/organizations/claude_code/managed_settings/rbac_groups`. That endpoint lists RBAC (role-based access control) Groups with managed settings and is part of the Claude Code Managed Settings API, in beta and available only to Claude Enterprise organizations. The `updated_at` field, in RFC 3339 format, marks when the group's settings or its position in the order last changed. A group's position changes whenever the number of groups ahead of it changes, so placing one group first shifted every group behind it.

A newer `updated_at` therefore signals either an edit or a move, and Liam's alert text should say so.